**Q: Our machines have never had any admin-deployed Claude Code settings. Any side effects if I add some just to turn on `disableDesktopLocalSessions`?**

There is one to plan for. `disableDesktopLocalSessions` is the managed setting that turns off on-device Code sessions in the Claude desktop app (v1.37937.0 or later). If deploying it means adding the first admin source on a device, Claude Code can stop applying the policy that Claude Desktop supplies. Desktop's egress allowlist is one example of policy that can be dropped this way.

To keep that policy, you need to let the embedding host, which here is Claude Desktop, add policy. Arrange this as part of the rollout if you rely on what Desktop supplies.